A Windows administrator at a hospital supplier manages PCs with Group Policy and wants to push Claude Code rules the same way. His first attempt created one registry value per setting, and he couldn't tell whether that layout was right.

Claude Code expects a single value. Managed settings in the Windows registry are stored as JSON in a value named `Settings`, of type `REG_SZ` or `REG_EXPAND_SZ`, under `HKLM\SOFTWARE\Policies\ClaudeCode`. The whole policy goes into that string, for example:

```json
{
  "allowManagedPermissionRulesOnly": true
}
```

Where he can't write the machine-level `HKLM` key, the HKCU mechanism is the alternative. It uses the same `Settings` value under `HKCU\SOFTWARE\Policies\ClaudeCode`. Claude Code reads either registry location at startup and checks it for changes every 30 minutes.